**The `ultrathink` keyword**

`ultrathink` is a keyword typed in Claude Code's interactive terminal. Version 2.1.311 (October 26, 2026) changed it to run its turn at xhigh effort on Opus 5.5, Sonnet 5.5, Haiku 5.5 and Fable 5.1 through Anthropic's API. When typed while Claude is working, it raises the rest of that turn. The release also restricted the keyword's rainbow to places where it can raise effort, and removed the rainbow when the word is quoted or part of a file path.